While writing a small HTTP wrapper for removing Claude conversations, a platform engineer named Hana has to decide which request headers her function always sends and which it can leave as optional arguments.

The Claude API's Delete chat compliance endpoint, `DELETE /v1/compliance/apps/chats/{claude_chat_id}`, lists two headers. The first, `anthropic-version`, is a string and is not marked optional, so her wrapper should always set it. The second, `x-api-key`, is an optional string. A working request can set the version to `2026-10-21` and authenticate with a Bearer token, leaving `x-api-key` out:

```bash
curl https://api.anthropic.com/v1/compliance/apps/chats/$CLAUDE_CHAT_ID \
    -X DELETE \
    -H 'anthropic-version: 2026-10-21' \
    -H "Authorization: Bearer $ANTHROPIC_COMPLIANCE_API_KEY"
```

Hana should test the wrapper only on chats she can afford to lose, because a successful call deletes the chat, its messages and its files permanently.